**Minimum predefined role to send messages on Claude Models on Google Cloud (Anthropic managed)?**

`roles/claude.user`, display name Claude User, granted on the Google Cloud project. It includes all the read access of `roles/claude.viewer` (every `get` and `list` permission on workspace resources) and adds the ability to create and change workspace resources. In practice that covers:

- sending messages
- counting tokens
- managing batches, files and skills
- managing Claude Managed Agents resources

The viewer role is read-only and won't be enough for message calls. `roles/claude.admin` also works because it contains everything in the user role, but it brings organization-level permissions on top.